**Do archived vaults have to be dealt with before the self-hosted Claude Managed Agents 0.20.0 maintenance window, or can that cleanup wait?**

The timing is flexible: delete them before the upgrade or after it. What you shouldn't do is skip the deletion. Vaults and credentials that were archived on a release earlier than 0.20.0 can still have their secrets sitting in your database or your secret manager, and deleting the archived items is how you deal with that.

There's a second, separate task to schedule. Releases before 0.20.0 could expose secrets, so check which of your secrets need replacing as part of the upgrade.